Before launch, the maker of a board-game collection tracker asks a friend to try creating an account using her Claude login. It works for him and fails for her.

He opens the OAuth app's **Settings** tab in the Claude Console and sees that **Who can link** reads **Test users only**. In the Signing in with Claude beta, including sign-up from your connector, the remedy for a tester who can't sign in under that setting is to add the tester's email address to the app's **Test users** list. He enters the address of the Claude account his friend uses. While the setting stays in place, his login page should show the Claude sign-in button only to test users, for example by checking a cookie, and must recognize her browser as a tester's. Otherwise every visitor sees a button that fails for them.